**No desktop alert from Claude Code in iTerm2**

An iTerm2 user who gets no desktop notification when Claude finishes a task in Claude Code may not have turned on iTerm2's alert forwarding, which that terminal requires. Two options control it, both reached from the **Terminal** page under **Settings > Profiles**. The first is a checkbox labeled **Notification Center Alerts**. The second sits behind the **Filter Alerts** button and is named **Send escape sequence-generated alerts**. Enable both so that iTerm2 displays the notifications Claude Code sends.